Aggregation, the way per-case scores combine into one eval result, should match the question that a Claude Platform eval is meant to answer. The mean is the right choice for typical-case quality. For rare high-stakes behaviours, such as data deletion or irreversible actions, fail-on-any or worst-case aggregation reflects what matters better, because a mean gets diluted by the easy cases in the set.